Once an end customer's Bedrock project is linked to their user profile and has its bucket and key saved, the project still has to be enrolled in Enterprise Frontier Safeguards (EFS). A company offering Claude on Amazon Bedrock does this per project, since EFS is on for each end customer's project and off for the AWS account. The AWS CLI command is `put-trusted-access-program-project-enrollment`, shown here for `us-east-1` with the project's ID stored in `PROJECT_ID`:

```bash
aws bedrock put-trusted-access-program-project-enrollment \
  --program-identifier anthropic-efs \
  --project-identifier "$PROJECT_ID" \
  --opt-in enabled \
  --region us-east-1
```